Amara, a student working on her first Android project, is reading documentation on embedding video meetings. A few page titles end in odd fragments like `| MSDK | And`, and she worries that those pages describe a separate edition of the library with different methods.

The Zoom plugin for Claude, published under `partner-built/zoom-plugin` in the anthropics/knowledge-work-plugins repository, addresses this in its Meeting SDK Android versioning and compatibility reference. It notes that some page titles in Zoom's Meeting SDK Android docs include suffix artifacts, giving `| MSDK | And` as an example. According to the reference, these suffixes indicate inconsistencies in how the docs were generated, not functional API differences. Amara can disregard the suffix and read those pages like any others.